**`type`: the field for finding the answer among content blocks (Claude API)**

`type` identifies what kind of content block each item in a Claude API response's `content` is, and it is the field to select on. Claude's answer is in blocks whose type is `text`. Position is unreliable, because a response that includes thinking opens with a `thinking` block, which leaves `content[0]` without a `text` field. In Python, where `response` holds the returned message:

```python
answer = "".join(b.text for b in response.content if b.type == "text")
```